A freelance developer named Tomasz has been hired to add trip planning to a client's event app. He needs flights, things to do and current prices, and he would rather not spend his first days studying reference manuals.

Amadeus Travel Builder, a Claude plugin made by Amadeus, is aimed at this kind of job. According to its marketplace listing, it is for building applications that include travel-related capabilities on live Amadeus data through the Amadeus Travel Builder APIs. The listing says it exposes flight search, tour and activity recommendations, real-time pricing and booking links, airport and city lookup, and other travel capabilities "with no API docs to read first."

That list matches what the client asked for. To get the plugin, Tomasz opens its page on the Claude marketplace and selects "Add to Claude."